**What a "No" rating does and doesn't do**

A rating of "No" in the Claude API feature eligibility tables says the feature is ineligible under that arrangement. It is not a promise of enforcement. Unless the Details column states otherwise, you can't count on the API to block the feature under HIPAA readiness, legacy zero data retention (Legacy ZDR) or Enterprise Frontier Safeguards ZDR (EFS ZDR, in beta). With either kind of ZDR, whatever data the feature handles sits outside your arrangement and is governed by the retention policy documented for that feature.